**Counting breakpoints on a continue request**

Consider a message thread on the Claude API (beta, `message-threads-2026-08-12`) whose create request put one cache breakpoint on `system` and one on `tools`, and which sends a top-level `cache_control` each turn. Every continue request, which sends only new messages, already has three of its four allowed breakpoints in use, even though it omits `system` and `tools`. Markers on messages the server stored earlier add nothing to the total. One more on a new message block fits, but a fifth produces a 400 error coded `thread_unsupported_request`.